URL encoding is required for every parameter value in a `claude://` link to the Claude mobile apps for iOS and Android. A space in the `q` parameter, which holds the text to prefill, is written `%20`. The slash between owner and name in the `repo` parameter, which selects a GitHub repository, is written `%2F`. The links themselves work only on accounts with Claude Code access.

```
claude://code/new?q=Fix%20the%20failing%20test&repo=anthropics%2Fclaude-code
```